Get effective organization settings, in Anthropic's Compliance API, gives a reading of the present moment. Nothing is snapshotted, so a response shows the resolved state as it stood when the request was read. History lives elsewhere: changes to most of these settings, though not necessarily all, surface as events in the Compliance API's Activity Feed. Call the settings endpoint for the current state, and query the feed to audit who changed what, and when.